An engineer at an online art school wants students to see brushwork in high definition during live lessons, and she also runs some classes in Chinese. Both choices are made when she initializes the Zoom Video SDK for Web. According to the video-sdk skill in the partner-built Zoom plugin, `client.init()` takes three parameters: `language`, a code such as 'en-US' or 'zh-CN'; `dependentAssets`, which names the asset source; and `options`, which holds optional settings.

The skill's sample call passes `patchJsMedia: true` and shows `webrtc: true` as an optional setting that enables WebRTC mode for HD. Turning it on looks like this:

```javascript
await client.init('en-US', 'Global', {
  patchJsMedia: true,
  webrtc: true
});
```

For the Chinese-language classes she would pass `'zh-CN'` as the first argument. Here `client` is the object returned by `ZoomVideo.createClient()`.